New agronomists at a seed company used to get a Claude Enterprise invitation from a small welcome script. Since IT arranged for accounts to be provisioned automatically by the company's sign-in service, every invitation attempt fails with status 400, although the script and its key are unchanged.

This is expected Admin API behavior under single sign-on. When a Claude Enterprise organization's identity provider provisions users automatically, invite creation returns 400. The rule covers both forms of automatic provisioning, JIT and SCIM, so moving from one to the other doesn't bring invitations back.

The invite step should come out of the script, leaving provisioning to the identity provider. Reads work regardless of the single sign-on setup, so the script can still check whether a hire has become a member, using the Python SDK and a key with `read:members`:

```python
client = anthropic.Anthropic()

users = client.organization.users.list(email="new.hire@example.com")

for user in users:
    print(f"{user.id}: {user.email} ({user.role})")
```